Professional judgment shows most clearly where a person altered what the AI produced. An analyst might correct two trial phases that Claude mischaracterized, add the internal team's strategic interpretation, and restructure part of the report. Recording such revisions, additions and overrides, each drawn from the author's own expertise, is the job of the "what you changed" element in an AI diligence statement, the disclosure that explains how AI and the author each contributed.